`allowedEgressHosts`, the egress allowlist of Claude Desktop on third-party (3P), has two states that both name no host: unset, and set to an empty list (`[]`). In Code sessions these states can behave differently, so they aren't interchangeable. They do share one limit, which is that neither restricts shell commands where Claude Code's sandbox doesn't run, such as on Windows.